Kofi, a backend developer, already asks Claude in his team's Slack channel to look at tickets and pull requests. Now he wants that check every morning, and he wonders whether unattended runs need separate access from the admin.

A Claude Tag scheduled job, one kind of routine (standing work set up from a channel), runs with its channel's connections, the same as an interactive request typed there. When the job touches a github.com repository, it uses the same GitHub connection the admin set up for interactive work. Kofi therefore sets it up in the channel where his typed requests already work, describing the schedule and the task in one message:

```text
@Claude every weekday at 9am, read the open threads in this channel, check the tickets and pull requests linked in them, and post a one-line status per item. Skip anything with a ✅ reaction.
```